Earlier in a chat, a seventh-grade English teacher worked through a short-story lesson with Claude. Now he wants versions for students below, at and above grade level, and he wonders whether he has to paste the whole lesson again.

He does not. The `k12-lesson-differentiation` skill, from Anthropic's k12-teacher-skills repository, has an English language arts (ELA) reference that tells Claude to detect which of four source-lesson scenarios applies:

- Scenario A: the lesson was produced or discussed earlier in the conversation.
- Scenario B: the teacher uploads the lesson.
- Scenario B2: the teacher links the lesson by URL.
- Scenario C: no source lesson is present.

His case is Scenario A. There the instruction is to use the earlier lesson directly, with the explicit warning "Do NOT re-ask the teacher to share it."